Without `version` in the request, an agent update in Claude Managed Agents (beta) is unconditional: it applies whatever version the agent is currently at. Conflicts are then settled silently. If two concurrent updates set the same field, or the same key in `metadata` (the agent's arbitrary key-value pairs), the later value is kept and neither caller sees an error. Failure remains possible under load, because a request can return a 429 error when too many writes reach the agent at once.